"Which class do I instantiate?" asks the developer of a bicycle-rental app in a team chat. The PHP backend should turn riders' damage reports into short repair tickets, and the company reaches Claude through Google's own managed offering on Google Cloud.

For Claude Models on Google Cloud (Google managed), the Anthropic PHP SDK provides `Anthropic\Vertex\Client`. The way to create it is the static constructor `::fromEnvironment()`:

```php
$client = Anthropic\Vertex\Client::fromEnvironment();
```

The namespace can mislead at first, because the SDK also contains `Anthropic\GoogleCloud\Client`. That beta class serves a different offering, Claude Models on Google Cloud (Anthropic managed), and is created with a `workspaceId`. The rental company's setup is the Google managed one, so the `Vertex` class is the correct match.